Only about two months after docs.claude.com became the home of Claude Docs on September 16, 2025, it was superseded. Anthropic announced on November 19, 2025 that the address would redirect elsewhere, because the documentation now lived next to the Claude Console to give developers a unified experience. The destination was the newly launched documentation platform at platform.claude.com/docs.